# One tool-using agent on Claude Haiku 4.5 and Claude Haiku 5.5: a comparison of cache behavior

An agent built on the Claude Messages API uses thinking, calls tools and has prompt caching enabled. Thinking blocks are the reasoning blocks that Claude returns and that the agent passes back in later requests. The two Haiku versions treat them alike until a person speaks again.

**What is the same.** On neither model can a thinking block carry its own `cache_control` marker. The block is cached as part of the request content when a later call sends it back with tool results, and this caching behavior occurs even without explicit `cache_control` markers. A request caches what it sends, not what it receives. If the second request places its breakpoint on the tool result, the entry holds the user's message, the first thinking block, the `tool_use` block and the tool result, while the reply to that request stays outside. As long as user messages contain only tool results, the cache remains valid on both models.

**What differs.** The split comes when a user message contains something other than a tool result, such as a typed follow-up question.

| Model | Earlier thinking blocks | Cache |
| --- | --- | --- |
| Claude Haiku 5.5 | Preserved by default in the cached prefix | Remains valid |
| Claude Haiku 4.5 | All stripped from context | Invalidated |

Claude Haiku 5.5 shares its behavior with Claude Opus 4.5 and later Opus models, Claude Sonnet 4.6 and later Sonnet models, and every Claude Fable and Claude Mythos model. Models outside that group behave as Claude Haiku 4.5 does.